Creating sessions and leaving them unused can block later work on self-hosted Claude Managed Agents under Docker Compose. Suppose a test script creates 10 sessions and messages none of them. An eleventh session's tool calls then wait and seem stuck, because each silent session took a slot on creation and can keep it for up to an hour. Those slots are the stack's workers: 10 are started, and each handles a single session's sandbox container at a time.